A hobbyist's telescope-control program is all Rust, except for one shell-out to a Python script that asks Claude to describe tonight's targets. She wants that script gone.

The Anthropic Rust SDK can call Claude Opus 4.6 on Amazon Bedrock's `bedrock-runtime` endpoint directly through its `platforms::bedrock` module:

```rust
use anthropic::{
    platforms::bedrock,
    types::messages::{MessageCreateParams, MessageParam},
};

#[tokio::main]
async fn main() -> anthropic::Result<()> {
    let client = bedrock::ClientBuilder::from_env()
        .region("us-west-2")
        .default_header("anthropic-version", "bedrock-2023-05-31")
        .build()?;

    let params = MessageCreateParams::builder()
        .model("global.anthropic.claude-opus-4-6-v1")
        .max_tokens(256)
        .messages([MessageParam::user("Describe the Orion Nebula briefly.")])
        .build();
    let message = client.messages().create(params).await?;
    println!("{}", message.text());
    Ok(())
}
```

No keys appear in the program, because `from_env()` relies on the default AWS credential providers, such as `~/.aws/credentials` or the `AWS_ACCESS_KEY_ID` and `AWS_SECRET_ACCESS_KEY` environment variables. The `default_header` line picks the API version and must stay for any model numbered 4.6 or lower. The call is asynchronous, hence `#[tokio::main]` and `.await?`, and `message.text()` yields the reply to print.